# Review: stream handling in an MCP server on Streamable HTTP

A reviewer checked the behavior of a Model Context Protocol (MCP) server against Streamable HTTP revision 2026-07-28, focusing on its Server-Sent Events (SSE) streams. The observed behavior and comments follow.

**Observed: a streamed `tools/call` sent two `notifications/progress` events, then the JSON-RPC response, and the stream closed.** Correct. The stream is scoped to that one request, progress may precede the result, and the final response should end it.

**Observed: an accepted notification POST returned `200 OK` with a JSON body.** Change this. An accepted JSON-RPC notification must be answered with `202 Accepted` and no body. The core protocol in this revision defines no client-to-server notifications on this transport, but the rule still describes how such a POST is handled.

**Observed: after the client closed a response stream, the tool kept running while the server waited for `notifications/cancelled`.** Change this. Closing the stream must be treated as cancellation of that request, and `notifications/cancelled` is used only on stdio. Each request owns its stream, so there is no doubt about which one ended. Work should stop as soon as practical, and no further message for that request may be sent.

**Observed: a client POSTed `subscriptions/listen` with a filter for tool list changes and also received `notifications/resources/updated`.** Change this. The listen stream delivers only the types the client opted in to, here `notifications/tools/list_changed`.

**Observed: the listen stream began with `notifications/subscriptions/acknowledged` and stayed open.** Correct. It remains open until the client or the server closes it.